# Claude Code troubleshooting: models, MCP sign-in and plugin marketplaces

**Symptom: you pinned Opus 4 or Opus 4.1, but Claude Code shows Opus 4.6.**
Both older models were removed from Claude Code on the first-party API in version 2.1.68 (March 4, 2026). Users with either model pinned were moved to Opus 4.6 automatically, so the change is expected.

**Symptom: Sonnet 4.5 with 1M context is missing on the Max plan.**
Version 2.1.49 (February 19, 2026) announced its removal from Max in favor of Sonnet 4.6, which had gained a 1M context window. The instruction was to switch in `/model`.

**Symptom: OAuth sign-in to an MCP server never completes.**
MCP is the open standard through which Claude Code connects to outside servers, and OAuth authentication to such a server normally finishes with an automatic localhost redirect. Version 2.1.63 (February 28, 2026) added a manual fallback: when the redirect doesn't work, paste the callback URL to complete authentication.

**Symptom: claude.ai MCP servers are available and you don't want them.**
The opt-out arrived in 2.1.63 as an environment variable:

```bash
export ENABLE_CLAUDEAI_MCP_SERVERS=false
```

**Symptom: a plugin marketplace git operation times out.**
Version 2.1.51 (February 24, 2026) raised the default git timeout from 30s to 120s and added `CLAUDE_CODE_PLUGIN_GIT_TIMEOUT_MS` to configure it. Run `claude --version` to see whether you have that release or a later one.

**Symptom: a plugin needs a particular npm version or registry.**
Support for custom npm registries and for pinning a specific version when installing plugins from npm sources also came in 2.1.51.